Step 1: Baseline is a step of the skill in Anthropic's single-agent-loop-kit repository, a starter kit for moving a router-and-subagents system toward one agent loop. Its job is to score the multi-agent system exactly as it runs today, so that each later change has a number to beat. Claude is told to reuse whatever evals the team already has before creating anything new, and to build only the parts that are missing. Sometimes the missing part is the entire eval.